**Do I have to write JSON to give Claude for Manufacturing our margin rules?**

No. The `onboarding` skill says never to ask anyone to write JSON. Claude is told to ask in plain words: "What margin do you usually quote at? And is there any customer, or any kind of job — prototypes, rush work — where it's different?" Your answer is then recorded as a `default` margin plus `by_customer` and `by_job_type` overrides, following the shape of `MFG_MARGIN_RULES`. Some answers won't fit that shape, and "depends on the job" is the skill's example. Such a rule is recorded as you said it and placed on the gaps list, the list of things still missing from setup.